Claude Haiku 5.5 became the selected model for Free, Pro, and Max users who had Claude Haiku 4.5 chosen when Anthropic removed Haiku 4.5 from the model selector on Oct 29, 2026. The model selector is the menu in Claude for picking a model. Anthropic's changelog stated that these users were switched to Haiku 5.5 and that nothing was deleted.